**I set "ctrl+j": null in my Claude Code keybindings file and reloaded VS Code, yet Ctrl+J still makes a new line. Now what?**

Look at the extension's log. Run **Claude Code: Show Logs** from the Command Palette and search for `Ctrl+J in the chat input still inserts a newline`. When that message is there, it names the problem, so fix whatever it points to. It is also worth confirming the basics: unbinding `Ctrl+J` requires Claude Code VS Code extension 2.1.309 or later, the line belongs under the `Chat` entry, and the file is `~/.claude/keybindings.json` unless `CLAUDE_CONFIG_DIR` is set, in which case it sits in that directory.